A developer making a meeting-notes assistant stores Claude's notes between conversations and sends each file back as raw text. She wants to know what layout to use, since Claude also requests reads and inserts by line number. The memory tool on Claude Platform recommends a format for a `view` command on a file: a header, then numbered lines.

```text
Here's the content of /memories/notes.txt with line numbers:
     1	Hello World
     2	This is line two
```

The header template is `Here's the content of {path} with line numbers:`. Numbering is 1-indexed, so the first line is line 1. Each number fills a field 6 characters wide, right-aligned and padded with spaces. One tab character sits between the number and the line's content. Her client-side handler builds this text and returns it in the `tool_result` block.